**Q: My understanding is that τ-bench grades how good the agent's replies read in the conversation. Is that how the score works?**

No, the score comes from the database. τ-bench is Sierra's open-source benchmark for agentic tool use, and the setup guide for Anthropic's Picking the Right Model workshop describes how a task runs. An agent talks to a simulated user over multiple turns and calls domain tools along the way, such as looking up reservations, changing flights and issuing refunds. When the conversation ends, the task is scored pass/fail on one question: does the final database state match the goal? A match is a pass, and a mismatch is a fail.